**Q: Minimum worker versions for a self-hosted sandbox that gets only `ANTHROPIC_WORK_SECRET`, no environment key?**

For Claude Managed Agents (beta), a worker that runs on nothing but the work item's secret (the per-session credential from Anthropic) must be at one of these releases or newer:

| Worker | Minimum version |
| --- | --- |
| `ant` CLI | 1.32.0, or 1.33.0 to use memory stores |
| Python SDK | 1.5.0 |
| TypeScript SDK | 0.125.0 |
| Go SDK | 1.72.0 |

The requirement applies to the worker inside the sandbox, so look at what your sandbox image installs. With the `ant` CLI, 1.32.0 is enough to authenticate, but sessions using memory stores need 1.33.0. A worker below these versions exits with an error and runs no tool calls.